`seenEventIDs` in the Go reconnect code for Claude Managed Agents is a `map[string]struct{}` used as a set of event IDs. It is filled from the session's history: `client.Beta.Sessions.Events.ListAutoPaging` returns an iterator, `history.Next()` advances it, and `history.Current().ID` is the key that gets stored. Once the loop finishes, `history.Err()` must be checked for a listing error. The live tail later consults this set to skip duplicates.

```go
seenEventIDs := map[string]struct{}{}
history := client.Beta.Sessions.Events.ListAutoPaging(ctx, session.ID, anthropic.BetaSessionEventListParams{})
for history.Next() {
    seenEventIDs[history.Current().ID] = struct{}{}
}
if err := history.Err(); err != nil {
    panic(err)
}
```